**Worked example: a quarterly review with Claude Cowork**

An analyst on a Max plan has a folder of sales exports and needs a budget spreadsheet and a slide deck. She uses Claude Cowork, which offers Claude Code's agentic capabilities in a visual interface. Cowork comes with Pro, Max, Ultra, Team and Enterprise plans in the Claude Desktop app for macOS, Windows and Linux (beta).

**The task.** She connects the exports folder and describes both deliverables. The project has several parts, and coordinating parallel workstreams on a complex project is something that Claude can do in Cowork.

**The outputs.** Cowork delivers professional results, so she can ask for a spreadsheet whose formulas work and for a presentation that is already formatted.

**The limits.** Suppose that Cowork runs code on her computer to process the exports. An isolated virtual machine hosts that code. Reading and writing are confined to connected folders, which means that last year's figures in a second folder can't be read until she connects that folder too. Her egress settings, which control outbound network access, determine what the code can reach over the network.

**A variation on Linux.** A colleague has unified Claude, where the message box no longer shows "Chat" and "Cowork" options. He hasn't set up virtualization, and he doesn't have to, because his tasks run in the cloud. He would need it only for Claude to run commands on his own computer. Tasks that use files or apps on his computer need Claude Desktop open.